**Fail-closed `confirm`, written as an allowlist**

A fail-closed `confirm` approves a fixed few tools and asks about everything else. In the Claude SDK computer toolset (beta, Python and TypeScript), `confirm` is your approval callable, and the few are the tools that don't affect the desktop: `screenshot`, `zoom`, `cursor_position` and `wait`. An ask-first list behaves the other way and approves whatever it omits, later additions included. In this Python version, `ask_user()` is your own prompt.

```python
from anthropic.tools.computer import BetaComputerConfirmContext

NO_EFFECT = {"screenshot", "zoom", "cursor_position", "wait"}

def confirm(context: BetaComputerConfirmContext) -> bool:
    if context.member in NO_EFFECT:
        return True
    return ask_user(f'Allow the "{context.member}" tool?')
```